Mei is writing a small client for looking up MCP tunnels and likes to send as little as possible. Her rule of thumb is to drop every header that is marked optional, and she is about to apply it to this call.

For the Claude API's Get Tunnel endpoint, `GET /v1/tunnels/{tunnel_id}`, that rule removes too much. Three headers are listed as optional: `anthropic-version` (a string), `anthropic-beta` (an array of AnthropicBeta values) and `anthropic-workspace-id` (a string). The `anthropic-beta` header is the exception in practice. The Tunnels API, to which Get Tunnel belongs, requires `anthropic-beta: mcp-tunnels-2026-06-22`, so the header has to carry that value whatever its optional label suggests.

Mei makes her client always send the beta header and lets callers supply `anthropic-version` and `anthropic-workspace-id` when they want them. The Tunnels API is in research preview and may change without a deprecation period.